**My warehouse helper answers a stock question, then the user follows up. I was told that tool-calling agents on the Claude API lose their reasoning at that point. True?**

Not as a rule. An agent that pairs Claude's thinking with tool calls can keep its reasoning from one turn to the next, and a small inventory agent is one example of that pattern.

Two conditions matter. Models differ in which earlier thinking blocks they keep, so check the one you run. Kept reasoning also costs tokens: a thinking block that stays in the context counts as input at the length of the full thinking. If Claude Opus 5.5 thinks for 3,000 tokens, those 3,000 tokens come back as input on the next turn, along with the prompt and the answer.